**Anthropic's pages on keys and Safety Cases keep showing Claude Console steps**

*Bedrock user here. I'm reading up on storage, keys and Safety Cases for Enterprise Frontier Safeguards, and every instruction assumes the Claude Console. Should I translate them to AWS myself?*

There's no need to, since AWS has written its own instructions. Apart from the Bedrock setup page, the pages in Anthropic's Enterprise Frontier Safeguards (EFS) guide describe the Claude Console, and EFS on Amazon Bedrock is set up through AWS. For all three topics, storage, keys and Safety Cases, work from AWS's EFS setup guide: https://docs.aws.amazon.com/bedrock/latest/userguide/anthropic-efs-enterprise-data-controls.html. Translating by hand is also risky during the beta, when some controls and data retention on Bedrock can differ from Anthropic's description. AWS is the party to ask about those differences.